**SEP prioritization in MCP**

SEP prioritization is how the Model Context Protocol (MCP) maintainers allocate review time among Specification Enhancement Proposals (SEPs). Under the roadmap updated 2026-11-16, a SEP that falls within one of the roadmap's priority areas gets expedited review and has the best chance of acceptance. A SEP outside those areas is not rejected automatically. It should expect a longer queue and a higher bar for justification, because maintainer review time is scarce and is spent on the priority areas first.